**In the ShopCo sample skill, GMV is the number to use for actual revenue, isn't it?**

No, that role belongs to NMV. The Business Terminology glossary in the example skill generated by `data-context-extractor`, from the `data` plugin in Anthropic's anthropics/knowledge-work-plugins repository, separates the two for the fictional company ShopCo.

GMV, Gross Merchandise Value, is the total order value before returns and discounts, and the glossary's note says "Use for top-line reporting". NMV, Net Merchandise Value, is GMV minus returns and discounts, and its note says "Use for actual revenue". Other ShopCo glossary terms build on NMV as well: Average Order Value and Lifetime Value are both defined from it.